Writing `yes`, `no`, `on`, `off`, `1` or `0` where `true` or `false` would go became acceptable in Claude Code on July 22, 2026. Letter case did not matter, and `true` and `false` remained valid. Version 2.1.218 made this addition, and it applied to boolean fields in the frontmatter of skills and plugins.